**Q: A teammate told me `track_progress: true` is mandatory when migrating to Claude Code Action v1.0. Is it?**

No. The v0.x-to-v1.0 migration checklist for Claude Code Action marks `track_progress: true` as optional, for those who need tracking comments in automation mode. Automation mode is what runs when a `prompt` input is provided, and in v1.0 it does not create tracking comments by default. Setting the input brings them back:

```yaml
- uses: anthropics/claude-code-action@v1
  with:
    track_progress: true # Forces tag mode with tracking comments
    prompt: |
      REPO: ${{ github.repository }}
      PR NUMBER: ${{ github.event.pull_request.number }}

      Review this PR for security issues
```

The input works only with certain pull request and issue events, and using it with an unsupported event causes an error. The checklist's last item is to test the migrated workflow in a non-production environment.